Not every Claude organization can fetch reports from the legacy Usage and Cost API. Those reports come from endpoints that belong to the Admin API and require Admin API credentials, so an organization without Admin API access has no way to call them. One group in that position is organizations on the claude.ai Team plan, to which the Admin API isn't available.